`/competitive-brief` is the command that starts the competitive-brief skill in Anthropic's Marketing plugin. The skill's argument hint tells the user what to put after the command:

```yaml
argument-hint: "<competitor or market segment>"
```

Typing the command is not the only way in. The skill is also triggered when the user asks for a competitive analysis, for competitor research or for a market comparison.